**Code Review, the managed service, compared with `/code-review`**

Code Review is a managed service that reviews every pull request in a repository automatically on GitHub. An Owner or a Claude Ship admin turns it on. It differs from `/code-review`, the local Claude Code command, which you type yourself in a session when you want Claude to look for bugs in your changes. Automatic coverage of all of a repository's pull requests comes from the managed service.